A junior developer, Kofi, has two identifiers pasted in a ticket, `svac_01SDCCSbTxrXDpWc1phhtcfK` and `fdrl_01SDCCSbTxrXDpWc1phhtcfK`, plus the name `prod-deploy-pipeline`. He must look up an access rule and is unsure which value belongs in the URL.

The prefix settles it. The Claude API's Get Federation Rule endpoint has a single path parameter, the string `federation_rule_id`, and federation rule IDs begin with `fdrl_`. A federation rule is an authorization rule binding an external OIDC identity to Anthropic. The `svac_` value is a service account ID, and the name is not the rule's ID, so Kofi uses the `fdrl_` value:

```bash
curl https://api.anthropic.com/v1/organizations/federation_rules/fdrl_01SDCCSbTxrXDpWc1phhtcfK \
    -H 'anthropic-version: 2026-10-21' \
    -H "Authorization: Bearer $ANTHROPIC_API_KEY"
```

His request needs an `org:admin` OAuth access token as the bearer value; an Admin API key is not accepted.